When a long Messages API exchange needs summarizing, the Claude API can write the summary and return it as a signed block. Later requests lead with that block and leave out the messages it covers. Anthropic released this in beta on September 14, 2026, behind the `compact-2026-09-04` header. Both the top-level request parameter that asks for the summary and the block that comes back are named `compaction`.